# Questions and answers: the "Performance review administrator" use case for Claude Cowork

**What does this use case cover?**
It is a Claude Academy walkthrough for HR work in Claude Cowork. An administrator publishes the company's performance framework as `/manager-review`, a skill (a reusable process) that every manager runs. The listed time is about 10 minutes.

**Must I install a plugin first?**
No. The Human Resources plugin is suggested as a starting point because it ships with `/performance-review` and other people-ops skills. Where an admin manages plugins and it isn't available yet, the step can be skipped, and the prompt for building `/manager-review` still works.

**What else is the Human Resources plugin for?**
It streamlines people operations: recruiting, onboarding, performance reviews, compensation analysis and policy guidance. One of its other skills, `/org-planning`, deals with headcount planning, org design and optimizing team structure.

**How does Claude find out who reports to whom?**
Through a connector, which lets Claude work directly with one of your systems. The Gusto connector pulls reporting lines along with the roster and review-cycle dates, so the packet is assembled for the right people.

**Can Claude see the cycle's deadlines?**
Yes, if you add the Asana connector, which is optional. It reads review-cycle tasks and deadlines so that nothing slips between self-review and calibration.

**Are other connectors suggested, and who decides what they can reach?**
Google Drive is suggested as well. You add a connector for each tool you want Claude to use, and you control the permissions and access.